Some runners send a marathon-coaching app one workout; others upload a year of training logs. The developer would like small requests to go to Claude Haiku 5.5 and large ones to Claude Opus 5.6. The app lives on Google Cloud, and the team has not yet chosen between the two Claude offerings there.

Token counting supports this routing, since it returns a message's input tokens before the message goes out. The pending choice does not affect it. Claude Models on Google Cloud (Anthropic managed) and Claude Models on Google Cloud (Google managed) both offer token counting for the Messages API on all models.

The app counts the request, compares `input_tokens` with its own threshold, and picks a model. Counts follow the tokenizer of the `model` passed, and each is an estimate that may differ from actual usage by a small amount.